Voice Constants vs. Tone Flexes is the part of a guideline document where the guideline-generation skill, in Tribe AI's Brand Voice plugin for Claude Cowork, clarifies what stays fixed and what adapts. Voice means personality, values and the "We Are / We Are Not" table of brand attributes and their counters, and it is constant across all content. Tone means formality, energy and technical depth, and it flexes by context.